New hires at a logistics firm keep arriving without Zoom accounts, and the HR systems analyst wants them created automatically. The Zoom plugin for Claude has a provisioning example in its guide "Backend Automation with Server-to-Server OAuth". A daily cron job on the schedule `'0 0 * * *'` gets an access token through `getZoomToken()`, the guide's cached token function, pulls new users from the HR system, and posts each one to Zoom with the token as a Bearer header:

```javascript
cron.schedule('0 0 * * *', async () => {
  const token = await getZoomToken();
  const newUsers = await getNewUsersFromHR();
  for (const user of newUsers) {
    await axios.post(
      'https://api.zoom.us/v2/users',
      {
        action: 'create',
        user_info: {
          email: user.email,
          type: 1,
          first_name: user.firstName,
          last_name: user.lastName
        }
      },
      {
        headers: { Authorization: `Bearer ${token}` }
      }
    );
  }
});
```

Endpoint details are in the plugin's `zoom-rest-api` skill.